An audiobook publisher has a queue consumer that asks Claude to write chapter summaries. No person runs it, and its developer wants it to have an identity of its own on Claude Platform.

A service account fits. It is the non-human identity that a token obtained through Workload Identity Federation (WIF) acts as, and its ID begins with `svac_`. The Admin API creates one from a `name` and an `organization_role` set to `developer`, using an `org:admin` OAuth token. In the Python SDK:

```python
client = anthropic.Anthropic()

service_account = client.organization.service_accounts.create(
    name="inference-worker", organization_role="developer"
)
```

The create endpoint answers with the new account, shown here in part:

```json
{
  "id": "svac_...",
  "name": "inference-worker",
  "organization_role": "developer",
  "created_at": "...",
  "type": "service_account"
}
```

The developer stores the `id`, because a federation rule names its target by that value.